Before every prospect call, Bianca's account executives stitch notes together from the CRM and old recordings. Bianca herself rebuilds the forecast in a spreadsheet so that it uses the team's own odds for each stage.

Customizing Claude's Sales plugin, Anthropic's pre-built package of sales skills and connectors, covers both jobs. She selects the plugin, chooses Edit with Claude from its menu, and provides three things:

- **Connect:** the CRM (like HubSpot or Salesforce) and the call-recording tool.
- **Share:** the qualification framework, deal stages, and competitive positioning.
- **Reference:** proposals and outreach that landed well.

With those in place, `/call-prep` produces briefs using the team's framework and recent call context, and `/forecast` weights pipeline by the team's stage probabilities. Bianca clicks Save plugin at the end of the session to add the customized version to her account.